A high-risk study gets periodic monitoring visits monthly or quarterly, a moderate-risk one quarterly or semi-annually, and a low-risk one semi-annually or annually, with enrollment rate also bearing on the frequency. These visits fall between two fixed points: site initiation, held before anyone is enrolled, and close-out, held once the last participant has finished. This is the monitoring schedule given in Anthropic's clinical-trial-protocol skill, part of the `anthropics/life-sciences` GitHub repository.